**Q: Experienced with Opus, tempted by Claude Fable 5.2 for code fixes. At comparable pass rates, which is cheaper per fix?**

Claude Opus 5.5, in Anthropic's test. The data covers the 463 problems of its SWE-bench Pro subset whose reference solutions pass with no network access:

| Model | Effort | Solved | Cost per solved task |
| --- | --- | --- | --- |
| Claude Opus 5.5 | default | 93.1% | $0.22 USD |
| Claude Opus 5.5 | `high` | 95.5% | $0.30 USD |
| Claude Opus 5.5 | `xhigh` | 96.5% | $0.75 USD |
| Claude Fable 5.2 | `low` | 94.6% | $0.39 USD |
| Claude Fable 5.2 | `high` | 96.3% | $1.39 USD |

At the top end, Opus 5.5 at `xhigh` is level with Fable 5.2 at `high` and costs a little over half as much per solved task.